Telling Claude who it is, what to do and what shape to return can happen in a single message. "You're a Customer Insights AI" opens one of Anthropic's consistency examples, which goes on to request a feedback analysis and list JSON keys. Another pairs "You're an insightful Sales Intelligence AI. Generate today's sales report." with "Structure the report like this:" and an XML template. In both prompts, the role, task and format specification sit together in the user turn.